Links made in the Verification Portal are limited in number. Each link ties one AWS account (for Amazon Bedrock) or one Google Cloud project (for Claude Models on Google Cloud (Google managed)) to the Anthropic organization that creates your user profiles, so that the account or project can send user profile IDs with its Claude requests. Once you need more links than the portal allows, ask your Anthropic account team.